`"enabled"`, `"log_only"`, and `"disabled"` are the values of `memory_sync_deletions` (TypeScript `memorySyncDeletions`, Go `MemorySyncDeletions`), the `EnvironmentWorker` option for locally deleted memory files in self-hosted Claude Managed Agents sandboxes (beta). The default, `"enabled"`, deletes the memory from the store after a later sync confirms the file is still gone. `"log_only"` performs those checks and merely logs what it would delete, which helps before trusting the default. `"disabled"` never deletes. Uploads and downloads are unaffected. Go uses `environments.MemorySyncDeletionsEnabled`, `environments.MemorySyncDeletionsLogOnly`, and `environments.MemorySyncDeletionsDisabled`.